Before sketching screens for a bookstore's operator portal, a front-end engineer named Ife wants a list of the display pieces the agent already offers, so that she builds a view for each.

The reference merchant agent in Anthropic's anthropics/commerce-agents repository has four built-in components, found in `merchant_agent/enrichment.py`: `present_metrics`, `present_digest`, `present_change_preview` and `present_suggestions`. `present_metrics` joins each pick from the snapshot, a queried series, a campaign or a recorded analysis and drops the rest with a note, so a card never carries a model-authored figure. `present_change_preview` shows a staged change, meaning a write that has not yet touched live state, and can show an earlier change again. Anything beyond these four is added by a vertical as an extension.